Anthropic has to know two things about a SPIRE workload before that workload sends its signed identity token (a JWT-SVID) to the token-exchange endpoint: who issues the tokens, and which workload is meant. You answer the first by registering the trust domain's OIDC discovery URL, which creates a federation issuer. You answer the second by matching the workload's SPIFFE ID in a federation rule. Both objects belong to Workload Identity Federation for the Claude API.